**`Unknown field '<key>'`**

Claude Code's `claude plugin validate` prints `Unknown field '<key>'` when a manifest contains a field that the schema doesn't define. Delete the field, or rename it to the name the message suggests. This message is a warning: validation fails on it only with `--strict`. At load time, Claude Code ignores fields it doesn't know.